**Can I run CMA sandbox pods on my cluster's ordinary container runtime with `cma-dispatcher`?**

The preflight checks of `cma-dispatcher`, which provisions one Kubernetes Agent Sandbox pod per CMA session, will not pass unless the runtime is gVisor or Kata. The SandboxTemplate's `runtimeClassName` must resolve to a RuntimeClass whose handler is `runsc` or `gvisor` (both gVisor) or a Kata handler.

Two related checks are worth settling at the same time. The SandboxTemplate must carry `networkPolicyManagement: Unmanaged`, and the check reads the template as the cluster stores it. The namespace must carry `pod-security.kubernetes.io/enforce: restricted`. All three checks apply on both the claim path and the direct path.